Each finding from risk detection in self-hosted Claude Managed Agents covers one risky act in an agent session. It includes excerpts from the transcript and a type of risk, such as **Followed a prompt injection**. Most findings add a recommended fix, linked to the page where you make it. Examples by location:

- Agent: turn off tools it doesn't need, or change a tool's permission.
- Vault: move a secret into a vault, or replace it.
- Memory store: edit or remove a memory.